**Does a patch update need the whole upgrade routine?**

*Question:* Hi all! Our last big upgrade of self-hosted Claude Managed Agents took a backup, a list of config changes and some downtime. The release I'm looking at now differs from ours only in the last number. Do I really have to repeat all of that?

**Answer:** A version where only the third number changes is a patch release, and a patch release of self-hosted Claude Managed Agents contains no migration (no database schema change). You can skip the backup. You can also skip the per-release change lists in the upgrade guide, the ones headed "From" followed by a version, such as "From 0.18.0".

On Kubernetes, your servers can also keep running during a patch upgrade. That allowance is stated for Kubernetes only.